Authors who want a catalog of their own for Claude Code plugins can run one next to the catalogs that Anthropic publishes, which include `claude-plugins-official` and topic-specific ones like `anthropics/skills`. Such a catalog is called a marketplace, and a repository defines it in `.claude-plugin/marketplace.json`. Marketplaces run by third parties get no review from Anthropic. The guide to building one is "Create a marketplace" in the Claude Code docs.